The operations manager of a museum's digital team hears that Claude Code can now shut out individual models. Before raising it at the weekly meeting, he wants to know two things: whether this applies to the kind of account the museum has, and which colleague should deal with it.

Anthropic's changelog entry titled "Admins can block specific models in Claude Code" answers both through its labels. The department given is "IT and admins", and the account types listed are Team, Enterprise and API. The feature it announces is `deniedModels`, a managed setting with which admins block specific models, even when the `availableModels` setting allows them. The manager compares the museum's account type with those three. If it is Team, Enterprise or API, it is among the types the entry lists, and the request belongs with whoever handles IT or administers Claude Code for the team.